**Q: So my mods work everywhere else, but I just opened a brand-new project folder and not one of them loads in Claude Code. Did I lose them somehow?**

The new directory is the clue. When no mod loads in a directory you opened for the first time, you haven't answered the trust prompt for that directory.

Go to the directory in your shell and start an interactive session:

```bash
claude
```

The session opens with the trust prompt, and you need to accept it. The symptom until then is that nothing a mod adds appears in that directory: no command, no drawing and no change in behavior.